A scripter's orchestration program reads from a pipe, shares that pipe with a sandboxing tool, and from then on its own blocking reads fail with `EAGAIN`. Nothing in the program's code changed the pipe's mode.

The change came from Anthropic's Sandbox Runtime (srt). When a pipe or socket is passed as `--control-fd`, the descriptor from which srt reads config updates while a command runs, srt puts it into non-blocking mode. That flag lives on the open file description, so it affects anything else holding the same description. Two typical cases are a shell's `exec 3<fifo` and a `pass_fds` of a descriptor that the parent goes on using. Each gets `EAGAIN` from its own blocking reads once the flag is set.

The fix is to give srt a dedicated, read-only end: the read end of a pipe that srt alone reads, while the caller writes its config lines to the other end.